Oleg teaches programming and projects his terminal onto the classroom wall. Whenever he returns from helping students at their desks, Claude Code has added a line summarizing the session. He finds it distracting in lessons and wonders whether his plan switched something on.

The line is the session recap, and it is on by default for every plan and provider. To stop the automatic ones, Oleg opens the settings with:

```
/config
```

There he turns off **Session recap**.

His scripted runs need no change, because the automatic recap never appears in non-interactive mode. Length is bounded too: Claude Code caps both automatic recaps and the output of `/recap`, the command that produces a summary on demand, at 400 characters.